To keep requests short, a meal-kit company's help chat drops the oldest entry from its history whenever the list grows long. After one trim, the list starts with something Claude said, because the customer's opening question was the entry removed.

That history breaks a rule of the Claude Messages API: the first message in the `messages` array must have the role `user`. Trimming code has to cut at a point where a customer message leads. In Python, a short loop does it before the Anthropic SDK call:

```python
import anthropic

client = anthropic.Anthropic()
messages = [
    {"role": "assistant", "content": "Your box ships on Tuesday."},
    {"role": "user", "content": "Can I swap the fish for tofu?"},
]
while messages[0]["role"] != "user":
    messages.pop(0)

response = client.messages.create(
    model="claude-opus-5-6",
    max_tokens=1024,
    messages=messages,
)
```

Later entries have more freedom, since consecutive same-role messages are allowed and merged into one turn.